**Does `"drop_block"` work with any thinking type?**

*I prune screenshots in a computer use loop with `thinking.type` set to `"between_tools"`, and figured `"drop_block"` would cover me.*

It won't. Setting `thinking.block_binding.prefix_mismatch_behavior` to `"drop_block"`, a beta option behind the `thinking-binding-controls-2026-08-01` header, tells the Claude API to discard thinking blocks that pruning invalidated on a model with preserved thinking. It is used with `thinking.type` set to `"adaptive"`, and doesn't work when the type is `"disabled"` or `"between_tools"`.

If your model accepts one of those two types and you use it, the cleanup falls to your application. Find the earliest screenshot you pruned, then remove every `thinking` block and every `redacted_thinking` block that comes after that point in the history.